Tomás maintains a scheduling app for a dental clinic in his spare evenings. Each time he opens a new session with his coding agent, he feels he is starting over, and a mistake corrected on Monday could easily return on Thursday. He wonders whether a review tool can carry its findings forward.

According to its listing in the Claude marketplace, Verity by Codacy does this. Verity is a plugin described as a pair programmer for coding agents, catching logic errors, intent gaps and security flaws before code reaches Git. The listing states that what it catches "feeds a knowledge base the next session builds on." A flaw caught in one of Tomás's sessions therefore goes into that knowledge base, and by the listing's account the following session has it to build on.